# The Sandbox as a Boundary

A sandbox, in Claude Managed Agents, is the place where an agent's `bash` commands and file tools execute. In a cloud environment it takes the form of an isolated Linux container, and every session receives a separate one. A file written by one session is therefore absent from the filesystem of another. Memory stores work differently: when several sessions attach the same memory store, they all share it.

Much of the design concerns what the sandbox leaves out. The agent loop, the session history, and the secrets held in vaults are all kept outside it on purpose. Code that runs through `bash` sits on one side of the boundary, and those three things sit on the other.

Vault secrets stay out by two different mechanisms, depending on the credential type:

- An **MCP credential** does not enter the sandbox at all. It is limited by the URL of the MCP server it was created for.
- An **environment variable credential** is visible to code only as a placeholder. A script that reads the variable gets the stand-in value and not the secret.

Isolation of this kind does not make the sandbox a safe place for everything. The security settings lower risk, and some risk remains. Whatever an agent has permission to read, it can also repeat in its own reply or in tool output. Data that must never leave the sandbox should not be put there in the first place.

Managed Agents is in beta and uses the header `managed-agents-2026-04-01`. The beta is available on the Claude API, Amazon Bedrock, Claude Platform on AWS, and Claude Models on Google Cloud (Anthropic managed).